**Review comments on a draft proposal for Claude Enterprise controls**

The quoted lines come from a draft about Inference hooks and the Compliance API. A reviewer's correction follows each one.

> "We will block disallowed prompts by polling the Compliance API."

Change the feature. The Compliance API works only after the fact, so it can't keep a request away from the model. Blocking belongs to Inference hooks, which are available to Claude Enterprise organizations only.

> "Our service will call Anthropic to register each hook decision."

The arrow points the wrong way. For Inference hooks, Anthropic calls our AI security server, the HTTPS service that we or our security vendor run, and the verdict is our response. Calling Anthropic's API from our side describes the Compliance API.

> "Every model call in the organization will be allowed or denied."

Narrow this claim. Verdicts are issued in real time for governed requests, which are the inference requests behind a user's conversation or session, and for covered files. Ungoverned requests and uncovered files get none. The model calls of hosted Claude Security scans (beta) and Claude Approvals (beta), for instance, never reach our endpoint.

> "File checks will screen all uploads everywhere."

Two qualifications are missing. File checks are in beta, and they examine files that members upload on claude.ai, but only some of those uploads. The `file` event fires for a covered file before it is stored, provided **Check files** is on. The server sees the file's details, and it sees the whole file only if an Owner turns on **Send file content**.

> "The server will redact the prompt and pass it along."

Remove this line. A verdict is allow or deny, and rewriting or redacting a prompt isn't supported.